Claude Sonnet 4.6, released on February 17, 2026, was Anthropic's latest balanced model at the time, pairing speed with intelligence for everyday tasks. In agentic search, it delivered improved performance while consuming fewer tokens. Extended thinking was supported at launch, along with a 1M token context window that was then in beta.